**Q: Which companies use Replit Agent 4, and for what?**

Anthropic's Replit case study says teams from Zillow to Duolingo deploy Agent 4, Replit's Claude-powered software-building agent, to ship internal tools. Amjad Masad, CEO and co-founder of Replit, described the time savings this way: "What previously required weeks of developer time now happens in a single afternoon." Masad also named a third company, saying, "AllFly rebuilt their entire application in days." Both statements about speed are Masad's claims as quoted in the case study, which presents Zillow and Duolingo as examples of teams using the agent for internal tooling.